# Design note: dating models and message capabilities in the Anthropic TypeScript SDK

**Purpose.** An internal compatibility table needs to record when the Anthropic TypeScript SDK (anthropic-sdk-typescript) first added the messages endpoint, early Claude models and platform support. This note fixes the entries and explains how to label them.

**Messages foundation.** The messages endpoint first shipped in version 0.11.0 (2023-12-19), with streaming helpers and with support for reading the base URL from an environment variable. General availability followed in version 0.14.0 (2024-02-13), so the table flags 0.14.0 as breaking, as that release did.

**Model rows.** A haiku model was added in version 0.18.0 (2024-03-13), and a new haiku model in version 0.32.0 (2024-11-04). These get two separate rows. The `claude-3-5-sonnet-20240620` model came in version 0.24.0 (2024-06-20). Version 0.37.0 (2025-02-24) added claude-3.7 along with support for thinking.

**Capability rows.** Citations date from version 0.36.0 (2025-01-23). Web search capabilities for the Claude API date from version 0.41.0 (2025-05-07).

**Platform rows.** Bedrock and Vertex have their own column because some additions were specific to them. Bedrock gained the messages API in version 0.16.0 (2024-03-04), about three weeks after messages became generally available. For Vertex, version 0.19.0 (2024-03-19) supported overriding Google auth and reported that the API had left private beta, and version 0.33.0 (2024-12-17) added token counting.

**Labeling rule.** Each row states the version and date of the addition in the past tense. A row records when something was added, and it makes no claim about present availability.